A museum's digital archivist has a large set of catalog entries to summarize with Claude. He has already trimmed the prompts as far as he can, nobody is waiting on an individual answer, and results tomorrow are fine.

The Batch API on the Claude Platform suits this job. It does not reduce the tokens sent or generated. It changes the delivery contract: he submits a set of requests, they are processed asynchronously within 24 hours, and every token in them bills at 50% off. In Anthropic's Python SDK, with `MODEL` as his model string and `entries` as a list of dictionaries:

```python
batch = client.messages.batches.create(
    requests=[
        {
            "custom_id": e["id"],
            "params": {
                "model": MODEL,
                "max_tokens": 1024,
                "messages": [{"role": "user", "content": e["text"]}],
            },
        }
        for e in entries
    ]
)
```

Once `processing_status` is `"ended"`, he reads `client.messages.batches.results(batch.id)`. Batch requests are single-shot, with no tool loop mid-batch.